# Code review: the examples block of a Claude Text to SQL prompt

A developer is adapting the Claude Cookbook guide "Text to SQL with Claude" (September 23, 2024; Python, model `claude-sonnet-5-5`) and wants chain-of-thought prompting for harder questions about an `employees` and `departments` database. The submitted block is:

```python
examples = """
<example>
<query>List all employees in the HR department.</query>
<sql>SELECT e.name FROM employees e JOIN departments d ON e.department_id = d.id WHERE d.name = 'HR';</sql>
</example>
"""
```

**Comment 1: the goal fits the technique.** Chain-of-thought prompting encourages Claude to work through a complex problem one step at a time. For Text to SQL, the guide says this can help when a query needs multiple operations or careful consideration of the schema.

**Comment 2: the reasoning is missing.** In the guide's chain-of-thought prompt, each `<example>` inside `<examples>` has three elements: `<query>`, `<thought_process>` and `<sql>`. This draft skips the middle one, so it never demonstrates the reasoning format.

**Comment 3: what the steps should say.** The guide's numbered steps name the tables, state how they join, pick the filter, and identify the columns or aggregate to return. Its version for this question, placed between `<query>` and `<sql>`, is:

```text
<thought_process>
1. We need to join the employees and departments tables.
2. We'll match employees.department_id with departments.id.
3. We'll filter for the HR department.
4. We only need to return the employee names.
</thought_process>
```

**Comment 4: only one SQL pattern appears.** The draft shows a JOIN with a WHERE filter and nothing else. The guide's earlier few-shot prompt, which pairs questions with SQL and has no reasoning steps, spreads three examples over three patterns. The HR join is one of them. A second computes `AVG(e.salary)` over the same join for Engineering, and a third finds the oldest employee with `ORDER BY age DESC LIMIT 1`. Those two questions are candidates for additional `<example>` entries, each with its own numbered steps.